**Focus Input and Open in New Tab shortcuts**

**Focus Input** in the Claude Code VS Code extension toggles focus between the editor and Claude: `Cmd+Esc` on Mac, `Alt+Y` on Windows, `Ctrl+Esc` on Linux. **Open in New Tab** opens a new conversation as an editor tab: `Cmd+Shift+Esc` on Mac, `Shift+Alt+Y` on Windows, `Ctrl+Shift+Esc` on Linux. The two Windows shortcuts require extension version 2.1.335 or later. Use them as well when a VS Code window on Windows is connected to WSL, an SSH host or a dev container.